# Worked Example: One mcpdo Session from Start to Exit

This timeline follows a developer testing an MCP server with `mcpdo`, the MCP Inspector v2 tool that parks open connections in the background daemon `mcpdod`.

**10:00.** No daemon is running. She runs `mcpdo connect` in two terminals at the same instant. She has done nothing to start a daemon, and she does not need to, because the first command that requires one launches it. Both commands try, and the `O_EXCL` lock file `mcpdod.lock` allows exactly one to win. Had the lock been left by a dead daemon, it would have been reclaimed. A live daemon is never taken over.

**10:05.** A non-interactive command receives an elicitation, which is a server's request for input from the user, and leaves it parked. The daemon holds it in memory until someone answers it or 10 minutes pass. She answers at 10:12, inside that window.

**12:30.** After lunch, the daemon is still there:

```sh
pgrep mcpdod
```

The search works because the daemon sets its process title to `mcpdod`. It has no maximum lifetime and remains up for as long as any connection is open.

**17:00.** She has three ways to finish. Once the last connection closes, the daemon exits on its own about 60 seconds later. A `SIGINT` or `SIGTERM` also stops it. She chooses the explicit command:

```sh
mcpdo daemon stop
```

The clean stop proceeds as designed. The daemon turns away new work, allows in-flight requests a short grace period, closes all connections, and deletes its socket, its token file and its lock.